**We use Claude Code through Bedrock with telemetry off. Does auto mode's classifier work the same for us as for Claude API users?**

Since Claude Code 2.1.236, it uses the same defaults. That release improved auto mode so that its classifier applies the defaults it has on the Claude API when Claude Code runs on Amazon Bedrock, Vertex AI or Foundry, and also when telemetry is disabled. The changelog names severity-scored classification as one of the defaults included. Your setup falls under two of the listed conditions, Bedrock and disabled telemetry, and either one is covered by the change.